**Questions and Answers: Getting Oriented With the zoom-meeting-sdk-windows Skill**

The zoom-meeting-sdk-windows skill documents the Zoom Windows Meeting SDK, a native C++ SDK for putting Zoom meetings inside Windows desktop applications. It ships in the partner-built Zoom plugin in Anthropic's knowledge-work-plugins GitHub repository.

*Which document matters most?*
The skill gives that rank to SDK Architecture Pattern, stored at `concepts/sdk-architecture-pattern.md`, and calls it the "master" document. It is the starting point whether the goal is one specific feature or a grasp of the whole architecture.

*How are the SDK's services arranged?*
They sit in a singleton hierarchy, which is a service tree with a depth of 4 levels. The skill maps it in `concepts/singleton-hierarchy.md`.

*Why might a project fail to build?*
According to the skill, the SDK headers contain dependency bugs that produce build errors. The Build Errors Guide supplies the include order that is required, along with fixes for missing `<cstdint>`, missing `AudioType` and missing `YUVRawDataI420`.

*What does a Custom UI meeting app involve?*
The developer picks either an SDK-rendered or a self-rendered approach. The skill adds that there are 13 Custom UI virtual methods to implement, and its Interface Methods reference lists them.

*What gave the skill's authors the most trouble?*
They named the missing Windows message loop, which stops callbacks from firing, as the hardest bug to find in their development work. Tracking it down took them about 2 hours.